**Q: I'm new to the Claude Agent SDK and I keep seeing "MCP" everywhere. What is it, and does it save me from hand-writing a tool for every service my agent has to touch?**

MCP stands for Model Context Protocol. It's an open standard for connecting AI agents to external tools and data sources. For an agent built on the Claude Agent SDK, it means you point the agent at an MCP server and the server supplies the tools. Your agent can then query databases, integrate with APIs like Slack and GitHub, and connect to other services, and you don't write custom tool implementations for them. Your work is configuration: you list the servers the agent should connect to and permit the tools it may call.